**Word (By Anthropic) extension: it has a PDF export tool, right? What else is in the tool list?**

Right, `export_pdf` is one of them. The Word (By Anthropic) extension, which lets Claude control Microsoft Word on macOS, provides nine tools, meaning actions that Claude can call:

```
create_document
open_document
get_document_text
insert_text
replace_text
format_text
save_document
close_document
export_pdf
```

Going by their names, four of them handle the document as a whole (creating, opening, saving and closing it), four work with its text (getting, inserting, replacing and formatting it), and `export_pdf` covers PDF output. The extension needs your explicit permission through macOS security prompts before it accesses Word.